**Q: What do I actually get back for each webhook endpoint when I list them through the Anthropic Terraform provider?**

The `anthropic_beta_organization_webhooks` data source returns endpoints in its `items` list, and each entry has nine attributes, all read-only: `created_at`, `description`, `disabled_reason`, `enabled_events`, `id`, `name`, `state`, `updated_at` and `url`.

Together they cover identity (`id`, `name`, `description`), delivery (`url` and the event types in `enabled_events`), status (`state` and `disabled_reason`) and timing (`created_at` and `updated_at`). Eight of the nine are Strings, with `url` marked Sensitive, while `enabled_events` is a Set of String. The provider (`anthropics/anthropic`) is in public beta, so breaking changes that require configuration updates are possible.